**I pointed my project report at the usage endpoint and my parser broke looking for `cost`. Do the parameters need changing too?**

The parameters stay as they are; only the row field differs. The usage endpoint of the Usage and Cost Analytics API accepts what you already send for cost by project and project tag, including the `claude_project_id` and `tags.claude_project[cost_code]` group-by values. It reports token usage, so each row has `usage` where a cost row has `cost`. In the C# and Go SDKs, read `Usage` instead of `Cost`. The range limit matches the cost request: up to 31 days. Grouping by project or project tag is in beta for Claude Enterprise organizations with access to project tags.